# Before and after: Curative's operating numbers with agents on Claude

Anthropic's article of November 10, 2026 gave several paired figures for the health insurer Curative. Gwen is its provider-contracting agent, and the later figures hold as of the article's date.

| Measure | Earlier | As of November 10, 2026 |
|---|---|---|
| New provider contracts | 2,100 in all of 2025 | 2,000 to 2,400 a week |
| Cost per contract | Original cost | About 20 million tokens, roughly a tenth of the original cost |
| Contracting team | 45 people at Gwen's launch | About 55, each about 2.5 times as productive |
| Claims dispute response, per the CEO | About 90 days | Under 30 minutes by email or fax |
| Systems engineering | 100 engineer-years once estimated for a claims system alone | 13 engineers rebuilt claims, prior authorization and finance systems in 2026 with Claude Code |

Contracts signed with Gwen had reached 23,000. CEO Fred Turner said the old pace of 2,000 a year would still have meant a 30-year build for a national network, a gap the article says hiring alone couldn't close. The lower cost per deal supports Curative's strategy of signing smaller providers that larger networks have often overlooked.

The faster dispute responses come from human-agent teams. Turner said most payers mail-merge templates together, while Curative's providers receive a customized letter about the individual claim.

All of the agents run on top of the rebuilt bespoke systems. "The claim system is Python running in AWS, and it has an MCP and it has an API, and Claude wrote it, so it understands it," Turner said.